**Why AWS can reject the add-in's token when you use your own Entra app**

An organization that puts its own Entra app in the Claude Office add-in's manifest, using the `graph_client_id` key, changes which app the add-in signs in as. The ID token then names that app's client ID as its `aud`, or audience, and AWS refuses it unless the ID has been listed. The Bedrock setup otherwise uses Anthropic's app ID, `c2995f31-11e7-4882-b7a7-ef9def0a0266`, for the OIDC provider's client ID list and for the trust policy's audience condition. The fix is to replace that value with the organization's app ID in the `CLAUDE_APP_ID` variable.